Ben Chan, Chief Operating Officer at Quantium, explained the company's choice of Claude in Anthropic's customer case study. Chan said Claude "processes complex information quickly while protecting sensitive data." Chan added that the alignment between Anthropic's focus on responsible AI development and Quantium's own ethical standards was crucial in the decision. Quantium is a data analytics and AI consulting company.